**Configure key** is the step of the AWS KMS console's Create key wizard (**Customer managed keys** > **Create key**) where four options are checked for a Claude customer-managed encryption keys (CMEK) key:

* **Key type:** Symmetric
* **Key usage:** Encrypt and decrypt
* **Advanced options > Key material origin:** KMS
* **Advanced options > Regionality:** Single-Region key

The next step, **Add labels**, asks for an alias, for example `anthropic-cmek`.